**I've been asked to run an AI workshop for our staff. I figure I can skip the educator course and jump straight into the trainer kit, since the slides are already made. Right?**

That order is backwards. The Claude Academy kit AI Fluency for pK-12 Train the Trainer assumes that the facilitator has already built their own AI fluency. Anyone who has not taken the main course, AI Fluency for pK-12 Educators, should start there first. The workshop deck is ready to run, but the kit is designed to extend a foundation that you already hold: the 4D Framework, the guardrails, and the judgment to use AI well in your own practice. Complete the main course, then pick up the trainer kit.